# Troubleshooting: `startup()` rejects or seems silent (TypeScript Agent SDK)

`startup()` in `@anthropic-ai/claude-agent-sdk` launches the Claude Code subprocess ahead of a prompt. Its signature is:

```typescript
function startup(params?: {
  options?: Options;
  initializeTimeoutMs?: number;
}): Promise<WarmQuery>;
```

**Symptom: the promise rejects with a timeout error.** Initialization didn't finish within `initializeTimeoutMs`, the maximum wait in milliseconds, which defaults to `60000`. If slow SessionStart or Setup command hooks are involved, check whether your code sets this parameter. Any explicit value, even `60000`, is the limit, including while a hook is running. When the parameter is unset, hook running time is excluded from the 60-second default for up to 10 minutes in total, so initialization can last 11 minutes at most. That allowance needs SDK v0.3.304 or later.

**Symptom: the promise rejects and the cause is unclear.** A successful call resolves to a `WarmQuery` after the subprocess has spawned and completed its initialize handshake. On rejection, inspect the error for `startupFailureReason`, an untyped property holding a `startup_failure_reason` value. It requires SDK v0.3.312 or later.

```typescript
import { startup } from "@anthropic-ai/claude-agent-sdk";

try {
  await startup();
} catch (error) {
  console.error((error as { startupFailureReason?: unknown }).startupFailureReason);
}
```

**Symptom: no hook messages appear during startup.** This is expected. `startup()` holds everything the subprocess emits before the handshake completes, and you receive it after calling `.query()` on the `WarmQuery` and iterating the result.

**Symptom: only one early `hook_progress` message arrives from a hook.** Of the progress messages that a `SessionStart` or `Setup` hook emits before the handshake completes, only the newest is kept, along with the hook's `hook_started` message. No output is lost, because the newest message carries all of the hook's output so far.